One chat box on a university's student services site takes everything: housing repairs, tuition payment plans, library fines, visa letters and password resets. The developer has already refined the prompts and added tools to the Claude chatbot behind it, and wants each student's opening message sent to the right place.

For a support chatbot that handles incredibly varied tasks, a separate intent classifier is an option. An intent classifier looks at the initial customer query and routes it, so a message about a broken radiator goes toward the housing conversation. The method has a cost: it requires an additional call to Claude, and that call can increase latency. The developer should weigh the possible extra wait against the benefit of routing. A classification guide in the Claude Cookbook, at https://platform.claude.com/cookbook/capabilities-classification-guide, covers building such a classifier.